calculus-integration-chapter.tex and calculus-integration-chapter.pdf are the two files Claude delivered in Claude Academy's course materials example, where a math professor converted handwritten integration notes. The .tex file is the LaTeX source, with packages configured for colored boxes, professional fonts and mathematical notation. It can be edited directly or used as a template for additional chapters. The .pdf file is the compiled 6-page result, showing the final formatting with all visual elements rendered.